The audit fields on items of the `anthropic_federation_rules` data source (Anthropic Terraform provider) come in two groups. `created_at`, `updated_at` and `archived_at` cover when a federation rule was created, when it was last updated and whether it is archived. `created_by_actor_id`, `updated_by_actor_id` and `archived_by_actor_id` record who did each of those things, as the tagged ID of the actor, which begins with `user_` or `svac_`. All six are read-only Strings.